**`tags.claude_apps[<key>]` values**

`tags.claude_apps[<key>]` is a tag form accepted by `group_by[]` on `GET /v1/organizations/analytics/usage`, the Claude API's beta token usage endpoint. For usage with no `claude_project_id`, it shows the chat or session's value for the key. For usage in a claude.ai Project, it shows the Project's value, and that is null if the Project has no value for the key. A value set on a chat or session while it's in that Project may or may not count.

```
group_by[]=tags.claude_apps[cost_code]
```